Fatima, a UX researcher at a language-learning startup, has Claude's accessibility report in hand and every listed problem fixed. A teammate asks whether they can skip trying the app with the software that blind users rely on. The accessibility-review skill, which produces such WCAG 2.1 AA audits as part of the Design plugin in Anthropic's knowledge-work-plugins repository, advises against skipping it.

One of the skill's tips is headed "Test with real assistive technology" and reads: "My audit is a great start, but manual testing with VoiceOver/NVDA catches things I can't." The audit is a starting point, and hands-on testing finds problems that it misses. VoiceOver and NVDA are the two screen readers that the skill names, and screen reader testing with them is also the third step of its five-step testing approach. Fatima's team should still go through the app manually with a screen reader running.